Counting an agent's web lookups, or capturing what it wrote to a file, can be done from the session's event stream in the Claude Managed Agents beta. Each tool call shows up with the tool's `name` and its `input`. Lookups are the calls named `web_search` or `web_fetch`, while calls named `write` carry `file_path` and `content` keys in their input. In Python, the filter for all of them is `ev.type == "agent.tool_use"`.

```python
BETAS = ["managed-agents-2026-04-01"]
n_search = 0

with client.beta.sessions.events.stream(session.id, betas=BETAS) as stream:
    for ev in stream:
        if ev.type == "agent.tool_use":
            if ev.name in ("web_search", "web_fetch"):
                n_search += 1
            if ev.name == "write":
                print(ev.input["file_path"], len(ev.input["content"]))
```